**Hi, new here. A user swears they never typed part of a message in their cloud session transcript. Could they be right?**

I fetched it from the Compliance API remote session endpoints in our Claude Enterprise org, and the role is `user`.

**Answer:** They could be. In any remote session, such as Cowork in the cloud, Anthropic's servers can add text for Claude to a `user` message. The transcript handles that added text unevenly: some of it is left out, and what remains is not always marked as added. A `user` message can therefore contain words that the person didn't write, and it can also lack text that Claude was given. Don't attribute every word in a `user` message to the user based on the role alone.